Sessions fired by a Claude Managed Agents scheduled deployment (beta) can be given async tools through one setting on the deployment itself, which then applies to every run's session. Turning this on is recommended for new deployments, with the caveat that it alters the way a client answers calls. The JSON request body enables it through the `async_tools` field:

```json
"async_tools": {"type": "enabled"}
```